Switching off a particular tool in the Claude Managed Agents toolset takes two pieces of information: which tool, and what state it should have. The tool is identified by a string like `web_fetch`, `web_search` or `bash`, and the off state is the boolean `false`. These become the fields `name` and `enabled` of one small object, for instance `{ "name": "bash", "enabled": false }`. That object goes into the `configs` array of the `agent_toolset_20260401` entry in the agent's `tools`. Requests use the beta header value `managed-agents-2026-04-01`.